**`prune_old_screenshots`**

`prune_old_screenshots(messages, keep_n=3, interval=25)` is Anthropic's example batch pruner for Claude computer use agents, published May 13, 2026. It gathers the positions of every block whose type is `image`. With `keep_n + interval` images or fewer, it returns the messages unchanged. Above that count, it overwrites a batch of older images with a text placeholder.

```python
def prune_old_screenshots(messages, keep_n=3, interval=25):
    """Replace older screenshots with text placeholders in batches.
    Only prunes when the total count exceeds keep_n + interval, so the
    message prefix stays byte-stable for `interval` turns between prunes."""
    image_positions = [
        (msg_idx, block_idx)
        for msg_idx, msg in enumerate(messages)
        for block_idx, block in enumerate(msg.get("content", []))
        if isinstance(block, dict) and block.get("type") == "image"
    ]
    if len(image_positions) <= keep_n + interval:
        return messages

    to_prune = image_positions[:-keep_n][-interval:]
    for msg_idx, block_idx in to_prune:
        messages[msg_idx]["content"][block_idx] = {
            "type": "text",
            "text": "[Image omitted]",
        }
    return messages
```